A marketplace application uses Claude for two jobs: answering buyers in chat and tagging thousands of listings in a background loop. The tagging calls crowd the trace viewer, and the developer has been filtering them out by hand whenever he investigates a slow chat reply.

The Anthropic Java SDK can switch OpenTelemetry tracing off for one client. Passing `false` to the client builder's `.openTelemetry(...)` method does it, so he creates a second client for the background work:

```java
var client = AnthropicOkHttpClient.fromEnv();
var quietClient = AnthropicOkHttpClient.builder().fromEnv().openTelemetry(false).build();
```

The chat code keeps using `client`, and the tagging loop sends its requests through `quietClient`. The setting is made on that one client's builder, so the application's registered tracer provider and the chat client's configuration need no changes.